Late on a Friday, a platform engineer named Sanna applies a new Terraform block for an existing Slack channel, and the apply fails. She worries that the channel is now half changed.

It is not. With the `anthropic_beta_claude_tag_slack_channel` resource in the Anthropic Terraform provider (public beta), Terraform tries to clear certain stored Claude Tag settings that `settings` leaves out, and the API does not always allow it. It can refuse to clear `guest_policy`, the setting for what Claude does while a Slack guest is in the channel. It refuses to clear an `environment_id`, the environment Claude's sessions run in, when that value names a restricted runner pool. In these cases the apply fails and changes nothing.

The fix is to add the stored value to `settings` and apply again. Sanna can find that value by importing the channel and running a plan.